**Q: Zoom WebSockets access token: which credentials, which endpoint?**

According to the WebSockets preflight runbook in the partner-built Zoom plugin for Claude (anthropics/knowledge-work-plugins), you generate the token with your S2S (server-to-server) credentials and your account ID. The token endpoint is:

```
https://zoom.us/oauth/token
```

The runbook also says to refresh the token before it expires. Confirming OAuth token generation is the first of the runbook's five checks, ahead of subscription configuration and the connection URL. Its decision tree lists an invalid token as one possible cause of a refused or closed WebSocket connection, alongside a wrong URL or a subscription config issue.